**My manager wants a two-minute briefing on what Anthropic shipped for autonomous agents in early April 2026. What should I tell her?**

Tell her about Claude Managed Agents, which launched in beta on April 8, 2026. It arrived as a fully managed agent harness for running Claude as an autonomous agent. Three things came with it: secure sandboxing, built-in tools, and server-sent event streaming. Developers worked with it through the API, where they could create agents, configure containers, and run sessions.

For the engineers who would try it, one requirement is worth passing along. At launch, every Claude Managed Agents endpoint required the `managed-agents-2026-04-01` beta header, whether the call created an agent, set up a container, or ran a session.